On a long train ride, an engineer at a regional bank needs to check exactly what a Zoom library declares, and his connection keeps dropping. He downloaded the Zoom Contact Center iOS SDK as a zip before leaving, and he wonders whether anything authoritative is inside it.

The iOS reference map of the partner-built Zoom plugin for Claude, in Anthropic's knowledge-work-plugins repository, answers this. It names two primary references for the SDK. One is the online documentation at https://marketplacefront.zoom.us/sdk/contact/ios/index.html. The other is the set of SDK headers, the files that declare the SDK's API, which are packaged in the iOS SDK zip. The map singles out one header by name: `ZoomCCInterface.h`.

Because the headers ship inside the zip, he already has a primary reference on his laptop. He unpacks the zip, finds `ZoomCCInterface.h` and reads the declarations there.